OCSF is short for Open Cybersecurity Schema Framework. Security posture events, the `org_security_control_attestation_updated` activities read from the Activity Feed of Anthropic's Compliance API, can be mapped to it. Each of these activities records a change to an attestation, a person's recorded statement about a security control, in fields including `control`, `action`, `status`, `actor` and `created_at`. The mapping is described in Anthropic's page "Map Security posture events to OCSF".